**Briefing: what to bring to a Claude for Manufacturing setup, and how each item is handled**

Plant staff preparing for the final groups of the interview run by the Claude for Manufacturing plugin's `onboarding` skill will meet five kinds of material.

**Standards and supplier terms (group 8).** Staff should know which of ISO 9001, AS9100 and IATF 16949 the plant is certified to, and at what revision. The skill also collects supplier quality clauses (material certs, first article inspection, PPAP submission level, right-of-access for audits), commercial terms (payment, freight, packaging, liability, tooling ownership) and approved suppliers by commodity, for example castings, bar stock, heat treat and black oxide.

**Templates (group 9).** Five skills each consume one plant-specific document, which is often specific to a customer program too. `quote-build` takes the quote layout, `ncr-writeup` the NCR form, `root-cause-capa` the 8D format, `trade-study-report` the trade study memo and `supplier-quote-request` the supplier RFQ package.

**Commercial rates (group 10).** Labor rate, burden rate, margin rules and downtime cost per hour can be shown in internal artifacts such as the `quote-build` cost-basis sheet and the morning report's priced downtime. They stay out of customer-facing artifacts, the readable setup summary, the config profile page, the gaps list, sample data and logs.

**Scrap costing basis.** It is internal-only but is not one of the sensitive rates, since it already sits in the ERP. With a live NetSuite connector it is read directly at this stage of the interview. Infor M3 does not supply standard cost to the plugin, so plants on M3 and plants without NetSuite connected are asked for it as an ordinary config value, and its origin is recorded.

**Credentials.** These should not be offered during the rates questions. Under `shared/secret-config.md`, a pasted password, token or API key is refused and never repeated.